**Which Agent Proxy cert files are safe to copy off the VM? `interception-ca.pem` is a PEM, so it's public, right?**

It isn't. On the self-hosted Agent Proxy for Claude Code runners (public beta), `interception-ca.pem` is the interception certificate authority's private key joined with its certificate. That file and `tls.key` stay on the proxy's VM.

The CA script that creates the proxy's certificates installs five files in `/etc/agent-proxy`:

| File | Mode |
| :- | :- |
| `interception-ca.crt` | 644 |
| `serving-ca.crt` | 644 |
| `tls.crt` | 644 |
| `tls.key` | 600, owned by `agent-proxy` |
| `interception-ca.pem` | 600, owned by `agent-proxy` |

Check the contents of anything you copy. No file that leaves the VM may contain the text `PRIVATE KEY`.